The `filename` and `title` fields on Claude Compliance API Activity Feed activities about a file, project document or artifact hold no name. As of September 24, 2026, they are always `null`, an empty string, or omitted. This also applies to activities recorded before that date, so older records do not reveal the name or title either.